Import statements need editing before a Go program can use Claude API version `2026-10-21`. The root import is not the only one affected: packages inside the SDK change too, so `github.com/anthropics/anthropic-sdk-go/option` becomes `github.com/anthropics/anthropic-sdk-go/v2/option`. Go gives each new major version of a module its own import path, which is the reason for the edits. With all imports updated, run this command:

```bash
go get github.com/anthropics/anthropic-sdk-go/v2
```

That `/v2` module path belongs to version 2.0.0 of the Anthropic Go SDK, the first to use `2026-10-21`.